Six 4-series models work with the Claude Platform web fetch tool: `claude-opus-4-8`, `claude-opus-4-7`, `claude-opus-4-6`, `claude-sonnet-4-6`, `claude-opus-4-5-20251101` and `claude-haiku-4-5-20251001`. Support for the tool does not imply support for dynamic filtering, the feature that lets Claude filter fetched content with code before it enters the context window. Within this group, dynamic filtering is limited to Claude 4.6 and later, which means the first four models in the list.